**Existing files replaced silently when Claude creates a file**

Asking Claude Code to create a file could once end with an existing file being overwritten and no mention of it. The January 5, 2027 release, version 2.1.359, addressed this with a check: Claude looks for an existing file first, and only then creates the new one. The change was made to the Write tool.